`CLAUDE_CODE_SESSION_ACCESS_TOKEN` is set by a Claude Code self-hosted runner in the environment of a wrapper script (self-hosted environments are a Team and Enterprise public beta). It contains the session JWT, prefixed `sk-ant-cc-`. The token's `act` claim identifies the session creator and includes the creator's email when the creating surface recorded it. Refreshes arrive over the stdin of the child Claude Code process, so the wrapper sees only the value from spawn time. Behind a self-hosted Agent Proxy, the variable holds a token that works only through the proxy, unless the runner registers directly.